**Q: I'm new to Claude Desktop on third-party (3P). Do my chats sit on a server somewhere, or on my laptop?**

They're on your laptop. Claude Desktop on 3P keeps conversations, settings, and credentials on the device itself.

SSH remote sessions are the exception. For those sessions, the remote host also stores the conversations, and for most credential kinds it receives your inference credential as well. If you use SSH remote sessions, count the remote machine as a second place that holds your data.

Local storage is also a separate question from what happens at the inference endpoint, the service that runs the model. Data handling there depends on the provider that your deployment uses.